**Q: Our pipeline gets an `org:admin` token from a federation rule, so it should be able to promote a member to admin through Claude's Admin API, right?**

It can't. An access token from a federation rule is unable to invite an admin, give a member the admin role, or change or remove an admin, even with the `org:admin` scope.

For an automated job that has to manage admins in a Claude Console organization, an admin can turn on **Allow API keys to perform sensitive actions**, which lets the job use an API key. With a personal key or service account key, the linked account must also be an admin. A leaked key has the same power for as long as the setting is on. If the job copies roles from another system, check how it treats admins, since it could remove them or take away their role.